Twenty minutes is the read timeout to give a model gateway and its proxies when a self-hosted Claude Managed Agents server has streaming off and keeps its default limit for model calls. The figure is the default of `limits.model_call_timeout`. On a server where that setting holds another value, the gateway and proxy read timeouts should match the configured value instead.